Fetching as many as 50 records of Anthropic staff access from a shell takes one command with two query values and two headers:

```bash
curl --fail-with-body -sS -G \
  "https://api.anthropic.com/v1/compliance/activities" \
  --data-urlencode "activity_types[]=anthropic_access" \
  --data-urlencode "limit=50" \
  -H "x-api-key: $ANTHROPIC_COMPLIANCE_ACCESS_KEY" \
  -H "anthropic-version: 2026-10-21"
```

Here `limit=50` caps the result count and the type filter selects the access records. The version header is `2026-10-21`, and the credential in `x-api-key` is a Compliance Access Key. What comes back are Access Transparency events from the Compliance API Activity Feed.